Who can give you credentials for tagging claude.ai projects? The primary owner of the Claude Enterprise organization where those projects live, working in claude.ai. Tell that person every scope your system requires up front, because a missing scope can't be attached to the key once it exists. The credential that the beta project tag endpoints expect is an Enterprise Admin API key.